A paraplanner at a small firm knows that one family sent in their latest tax return along with some estate paperwork during the quarter. Before the review, she wants to see whether the advisor's prep notes will mention those uploads, and where.

They belong in the Planning Opportunities checklist of the pre-meeting template, the layout that Anthropic's Claude for Financial Advisors plugin uses for the client review prep document made by `/pre-meeting`. One checklist line covers them:

```
- [ ] Beneficiary & estate doc review: [documents uploaded in this period, tax returns included, per the estate platform]
```

The item lists documents uploaded in the period, and tax returns count among them. The list is what the firm's estate platform reports, so the family's return shows up on this line if that platform records it as uploaded during the period.